Live text display, early action on a streamed tool call or other partial output, and conversations that resume after an early stop all expose a Claude app to the same event. So does consuming the event stream of a Managed Agents session (beta). In each situation a safety classifier can halt the response for a possible policy violation while it is in progress. Claude Platform calls that event a streaming refusal, and apps with any of these traits need to detect and handle it.